**Hosted on Azure (Claude in Microsoft Foundry)**

Hosted on Azure is one of two hosting options for Claude models in Microsoft Foundry, which can serve Claude Desktop on third-party (3P) mode. Inference runs in an Anthropic-operated service on Azure infrastructure, not in the customer's Azure tenant. Anthropic processes prompts and completions on Azure infrastructure and stores retained content there. Retained content includes content that Anthropic's safety systems have flagged for Anthropic to review.